Moving one agent from one environment to another in Claude Managed Agents can change what it is able to look up on the web. Started in a self-hosted environment or in one with `unrestricted` networking, the agent searches and fetches pages with no limit from the environment. Started under the deny-by-default policy, it is held to a list of permitted hosts, even though searching and fetching are carried out on Anthropic's servers. That policy is named `limited`, the list is `allowed_hosts`, and the affected tools are `web_search` and `web_fetch`.